Kwame coordinates volunteers for a food bank and has written a workflow for Claude that builds weekly shift plans. Before handing it to colleagues, he asks himself what exactly he ought to check.

Anthropic's Complete Guide to Building Skills for Claude says that, based on early experience, effective testing of a skill typically covers three areas. Triggering tests make sure the skill loads at the right times. Functional tests verify that it produces correct outputs. Performance comparison proves that the skill improves results against a baseline without it.

Kwame organizes his checks accordingly. He lists requests that should and should not load his skill, confirms that the shift plans it produces are valid and that edge cases are covered, and then compares a planning session with the skill against one without it.